The /alts-brief skill, which prepares alternative-investments briefs in Anthropic's Claude for Financial Advisors plugin, describes its output as "an advisor-facing prep document, not pre-cleared client communication". For that reason, if any part of the brief will be shared with the client directly, the skill tells Claude to recommend running it through /compliance first.